The lead-finder skill in Anthropic's Small Business plugin normally derives an Ideal Customer Profile, a description of a business's best customers, from customer data. With fewer than about ten customers, it tells Claude to say that there is no statistical pattern yet and to build the profile from the owner's judgment instead. Its guide adds the warning, "Do not dress up a hunch as analysis."